### How do my tools appear inside the Python that Claude writes?

*I'm reviewing generated scripts and expected keyword arguments, something like `path=...`, with parsed objects coming back. What's the actual convention?*

Each tool shows up as a function that is awaited and takes a single dict of arguments. That holds for programmatic tool calling on the Claude API, which requires the code execution tool at `code_execution_20260120` or later and a supported model such as `claude-opus-5-6`. A call looks like this:

```python
status = await check_health({"endpoint": endpoint})
```

Tool results come back as strings, so JSON gets parsed in the script with `json.loads(...)`:

```python
file_info = json.loads(await get_file_info({"path": path}))
```

After that line, the code can read fields such as `file_info["size"]`.